**Can a deploy slash command in a Claude Code plugin see the current commit and app version?**

Yes, through inline bash, where a command written as !`...` in the prompt is executed. The example `commands/deploy.md` in the plugin-dev command-development skill (Anthropic's claude-plugins-official repository) injects live context with two such lines:

```markdown
Current git state: !`git rev-parse --short HEAD`

Build info: !`cat package.json | grep -E '(name|version)'`
```

The first supplies the git state and the second supplies build info from `package.json`. A seven-step deployment checklist follows, where `$1` is the environment argument:

1. Validate configuration settings
2. Build application for `$1`
3. Run pre-deployment tests
4. Deploy to target environment
5. Run smoke tests
6. Verify deployment success
7. Update deployment log

The prompt ends by asking for deployment status and any issues encountered.